A cold OpenID Connect (OIDC) discovery can fall on the first request when the Claude apps gateway is hosted on Cloud Run. The Cloud Run setting that prevents it is `min-instances: 1`. Two other choices complete the service definition. The gateway's config reaches the container as a mounted secret volume. The port needs no change when Cloud Run uses its default `PORT`, because `8080` is also the default of the gateway's `listen.port`; writing `port: ${PORT}` works too.